Researching a stock inside Claude with live market data is the purpose of the Equibles plugin, which appears in the Claude marketplace. Someone who wants a company's price, options, financials or valuation, its earnings calls, its 13F and insider ownership, a stock screen, or a filing cited down to the line will find each of those topics named in the listing for Equibles.